**Decision guide: drawing a zoom in a claude-tag-oncall time chart**

A time chart, as defined in `references/charts.md` of Anthropic's claude-tag-oncall plugin, shows where one subject's wall-clock time went. Its zooms examine chosen ranges closely. These rules settle the choices involved.

**Which ranges get a zoom?** The start-up and the single longest interval always do. Otherwise there is one per problem, with a ceiling of four zooms.

**What goes in the image?** One PNG carries two panels sharing an x-axis. The subject's lanes (its layer timelines), cropped to the range, go on top. Underneath is a waterfall in the style of a browser network panel or APM trace viewer. Requests, queries, queue waits and retry attempts each take a row, ordered by start time, marked with a duration and indented beneath the outer interval bracketing them.

**Is an empty stretch a gap?** Only along the main chain, measured from one step's end to the start of the next step under the same parent. Parallel steps appear as rows but never produce a gap.

**Does the gap get a label?** Yes, when it is the largest in the range or at least 5% of it.

**How is a problem gap drawn?** As a hatched span in the problem hue and never as a solid bar, so that a wait never looks like work.

**How are retries shown?** Up to about 20 attempts, separate rows let the loop read as a staircase. Beyond that, a single row labelled "N attempts × T s" replaces them.

**What does the caption say?** It gives the zoomed range, the largest main-chain gap and what the subject was waiting on during it.

**Is it ready to post?** Only once it is saved at 200 dpi or more (100 dpi blurs in Slack) and opened to check for clipping, overlapping labels and a takeaway visible at Slack preview size.